After a key leak in a Claude Console organization, an unfamiliar admin can still be on the member list even though the key has been deleted. An invitation sent through the Admin API with `POST /v1/organizations/invites` produces a membership that key deletion doesn't reverse. By default, API keys can't send that request at all. The scenario becomes possible when a Console Admin API key is exposed while the organization has the exception turned on, through the Security page setting **Allow API keys to perform sensitive actions**.